**What shape a permission callback takes**

A backend developer at a logistics company, Tomás, has written a plain function that returns `True` or `False` to say whether his Claude agent may run a tool. He wants to plug it into the Python Agent SDK and isn't sure what arguments it should accept.

The `can_use_tool` option of `ClaudeAgentOptions` expects an async function with three parameters: `tool_name` (a string), `input_data` (a dict of the tool's input) and `context` (a `ToolPermissionContext`). It answers with a `PermissionResultAllow` or a `PermissionResultDeny` object rather than a boolean. All three types come from `claude_agent_sdk.types`. Tomás also keeps the gated tools out of `allowed_tools`, since allow rules approve calls before the handler runs.

```python
from claude_agent_sdk import ClaudeAgentOptions
from claude_agent_sdk.types import (
    PermissionResultAllow,
    PermissionResultDeny,
    ToolPermissionContext,
)


async def handler(
    tool_name: str, input_data: dict, context: ToolPermissionContext
) -> PermissionResultAllow | PermissionResultDeny:
    return PermissionResultAllow(updated_input=input_data)


options = ClaudeAgentOptions(can_use_tool=handler)
```